**Limits on reusing discovery documents aren't only an English thing, correct? US cases can have them too?**

Correct, as the privilege-log-review skill in Anthropic's claude-for-legal litigation-legal plugin describes it. Alongside the England & Wales rule in CPR 31.22, which confines disclosed documents to the proceedings they came from unless an exception applies, the skill notes that in the US protective orders and Rule 26(c) may impose similar restrictions. Its advice for a US matter is to check the order. For jurisdictions other than these, it says similar restrictions commonly apply and that the local rule should be checked.